Diego is about to write manifests for his company's Claude Code sign-in service and wants to know which Kubernetes objects it takes. On Amazon EKS, Claude apps gateway is a standard Deployment plus a Service and an Ingress. The AWS example, a working example for customer-managed infrastructure rather than a supported production deployment, calls for these settings:

- `serviceAccountName: gateway`, the service account annotated with the IAM role that supplies Amazon Bedrock credentials through IRSA.
- `gateway.yaml`, the gateway's configuration file, mounted from a ConfigMap.
- The secrets mounted at `/secrets`.
- The readiness probe pointed at `GET /readyz`.

For the front end, the Ingress is managed by the AWS Load Balancer Controller, which provisions an internal Application Load Balancer.